Running a small bakery leaves Tomás little time at a computer. When he has a question that needs current information, he dreads typing queries, scrolling through lists of links and opening tab after tab to see which ones matter.

Web search in Claude, the feature that lets Claude search the internet, removes that step. Anthropic's March 20, 2025 announcement explains that instead of the user finding search results, Claude processes relevant sources and delivers them in a conversational format. Tomás therefore asks his question in a conversation and receives an answer in the same conversation, with the sources worked into it. Information that Claude takes from the web comes with direct citations, so he can still check the originals when he wants to.